To have a self-hosted Claude Managed Agents worker act only when a session run begins, start by subscribing a webhook to `session.status_run_started`. When a delivery comes in, verify it before doing anything else. Next, use the SDK's work poller to claim items from the environment's queue until it is empty. Finally, give each claimed item to the worker's `handle_item()` method (the Python name; TypeScript uses `handleItem()` and Go uses `HandleItem()`). Register, verify, drain, handle: together these four steps form webhook-driven wake.